Chat is the Claude surface that Anthropic's "The Founder's Playbook: Building an AI-Native Startup" recommends for a question, a rewrite, or a quick brainstorm. The reason given is "Fast, conversational, no setup." The guide lists three sample uses from the daily work of running a company: pulling the one-sentence takeaway from a dense investor memo, sanity-checking a claim before a board meeting, and making sense of a long Slack thread with the team.